**Q: Is it true that writing code was only a small slice of the effort on the Cox Communications and Accenture AI project?**

It is, by Accenture's account. A June 29, 2026 Claude case study says Claude Code changed how fast the building went, and it quotes Katherine Mohrig, who leads the Cox engagement at Accenture: "Only about 25% of our time is spent on actual development." She said the majority of the team's effort goes to data enrichment, validation and cleansing, to security gateways, and to partnering with the business for testing and buy-in. The building in question covered Cox's marketing and sales agents and the context and data systems that support them.